**When does a plain container id suffice?**

*I use Claude's code execution from Go, no skills involved, and want the files from one request to be there for the next. What's the way to pass the container back?*

Use the `OfString` variant of the `Container` union. In the Anthropic Go SDK it passes back a container id when no Agent Skills are in use. Keeping files across requests is one such case, and a `pause_turn` continuation is another.

```go
// id is the container id from the earlier response
Container: anthropic.MessageCreateParamsContainerUnion{OfString: anthropic.String(id)},
```

Should you add skills later, switch variants: `OfContainers` then carries the container's `ID` beside the same `Skills`. Neither form is beta, and both go in `anthropic.MessageNewParams` on `client.Messages.New`.